`client.beta.sessions.events.toolRunner` creates the session tool runner for Claude Managed Agents in the TypeScript SDK. The runner executes the custom tool calls that are allowed, sends their results to the session and reconnects for you. It takes the session ID and an options object with `tools` and `maxIdleMs`, where a `maxIdleMs` of `0` means no idle timeout.

```typescript
// runTests is a tool defined with betaZodTool
const runner = client.beta.sessions.events.toolRunner(session.id, {
  tools: [runTests],
  maxIdleMs: 0,
});
```